**`model.speed` on `anthropic_beta_agent`**

`model.speed` is the inference speed mode in the `anthropic_beta_agent` resource of the Anthropic Terraform provider. It accepts `"standard"`, the default, or `"fast"`. According to the provider's documentation, `fast` gives significantly faster output token generation at premium pricing. Not all models support it, and an invalid combination is rejected at create time. If `speed` is removed from the configuration, the current value is kept until the model `id` changes.

```terraform
model = {
  id    = "claude-opus-5-5"
  speed = "standard"
}
```